**Auditing Gemfile dependencies across our cloud clients**

*I inherited a Ruby monorepo that calls Claude on Google Cloud and AWS. The Gemfile has `googleauth`, `aws-sdk-core` and `aws-sdk-bedrockruntime`. Which client needs which? I'd like to prune.*

In the Anthropic Ruby SDK, the extra gems map to the platform clients like this:

- `googleauth` is needed by `Anthropic::VertexClient` (Google Cloud, Google managed) and by the beta `Anthropic::GoogleCloudClient` (Google Cloud, Anthropic managed).
- `aws-sdk-core` is needed by `Anthropic::BedrockMantleClient` (Amazon Bedrock, `bedrock-mantle`) and by the beta `Anthropic::AWSClient` (Claude Platform on AWS).
- `aws-sdk-bedrockruntime` is needed by `Anthropic::BedrockClient` (Amazon Bedrock, `bedrock-runtime`).

Search the repo for those five class names, and keep each gem whose client appears.